**Loading both instruction files without repeats**

To have Claude Code use `CLAUDE.md` and `AGENTS.md` together, a project can get all of its `AGENTS.md` files, up and down the tree, alongside `CLAUDE.md`. No file arrives twice: a check by path, followed by a check by content, catches an `AGENTS.md` that `CLAUDE.md` `@`-imports or links to. The setting that produces this behaviour is `instructionFiles` with the value `claude-md-and-agents-md`, in the built-in plugin called agents-md.